**The Marketplace reference in the Zoom plugin**

The Zoom plugin is a partner-built Claude plugin in Anthropic's `knowledge-work-plugins` GitHub repository, made for planning, building and debugging Zoom integrations. Its general skill includes a reference file, `partner-built/zoom-plugin/skills/general/references/marketplace.md`, that explains how to navigate the Zoom App Marketplace developer portal. The file describes the Zoom App Marketplace, found at marketplace.zoom.us, as the place where developers create, configure and publish Zoom apps.